# Briefing: Recurring Reporting with Anthropic's Product Management Plugin

**What it is.** The Product Management plugin is one of Anthropic's plugins in the `knowledge-work-plugins` GitHub repository. Cowork, Anthropic's agentic desktop application, is its primary target, though Claude Code can run it too. It spans writing feature specs, managing roadmaps, communicating with stakeholders, synthesizing user research, analyzing competitors, and tracking product metrics.

**What it contains.** Along with its slash commands, the plugin includes seven skills: `feature-spec`, `roadmap-management`, `stakeholder-comms`, `user-research-synthesis`, `competitive-analysis`, `metrics-tracking`, and `product-brainstorming`. Two of them, `metrics-tracking` and `stakeholder-comms`, bear on regular reporting.

**Reviewing the numbers.** The `/metrics-review` command analyzes product metrics, picks out trends, compares results with targets, and surfaces actionable insights. The `metrics-tracking` skill covers the product metrics hierarchy, goal setting with OKRs, dashboard design, and review cadences.

**Reporting to people.** Status updates come from `/stakeholder-update`, in weekly, monthly, or launch form. Each is tailored to its audience, whether executives, engineering, or customers, with context drawn from connected tools. The README's example is a weekly update for an executive team: context is pulled from the project management tool, chat, and docs, and the result is an executive summary of progress, decisions, risks, and next milestones. Templates by audience, risk communication, and decision documentation are the subjects of `stakeholder-comms`.

**How to get it.** Add the marketplace first, then install the plugin:

```
claude plugin marketplace add anthropics/knowledge-work-plugins
claude plugin install product-management@knowledge-work-plugins
```